**Briefing: why clinical-note-extract defaults to null**

*Subject.* The clinical-note-extract skill in Anthropic's anthropics/healthcare repository extracts schema-defined fields from clinical notes. Its `failure-modes.md` catalog groups three of its eight failure modes under one root cause.

*The shared cause.* The catalog says that required-field fabrication, fabricated terminology codes and parametric-knowledge leakage all arise because the model prefers a confident answer over an honest null.

*The three failures, as the catalog describes them.*

- **Required-field fabrication (failure mode 2).** The schema marks a field required, the note lacks it, and the model completes it anyway. "June 2020" becomes "2020-06-01", and a redacted drug name becomes a plausible drug. Rule 2, null by default, prevents this.
- **Fabricated terminology codes (failure mode 3).** The model emits SNOMED, CUI, MeSH, MedDRA or ICD identifiers that are syntactically well-formed. Some do not exist, and others exist but map to the wrong concept. The guard is Rule 4 (never emit a code) together with the orchestrator's validation pass.
- **Parametric-knowledge leakage (failure mode 4).** Even when told to "extract only what the note says," the model applies its own clinical knowledge. It corrects a wrong drug indication, fills in a normal range or infers a diagnosis from findings. Rule 3 (extract, don't know) prevents this.

*The common guard.* All three are handled the same way. `null` is the default, and any positive value must carry proof, either a span (the verbatim source text from the note) or a validated code. A field that the note does not support is returned as an explicit null with a reason.